The nightly report from a bakery's production planner came back nearly empty. For that one run, the developer had passed a single new tool, assuming it would be added to the four that the agent already had. The session ended up with only the new tool.

This is how overrides work in Claude Managed Agents (beta). When a session is created with an `agent` object of `type: "agent_with_overrides"`, any value supplied replaces the agent's value for that field in full, with no merging. To grant one more tool, `tools` must contain the complete set. In Python, where `existing_tools` and `new_tool` are the developer's own variables:

```python
session = client.beta.sessions.create(
    agent={
        "type": "agent_with_overrides",
        "id": agent.id,
        "tools": existing_tools + [new_tool],
    },
    environment_id=environment.id,
)
```

Full replacement applies equally to `model`, `system`, `mcp_servers` and `skills`.